How can an application learn that Claude's output failed to conform to its schema? With structured outputs or strict tool use on the Claude Messages API, a nonconforming response is possible but uncommon. On models later than Claude 5.5, the API can flag that case in the `stop_reason` field, which states why generation stopped, by setting it to `schema_enforcement_failed`. An application that sees this value drops the response and executes none of the tool calls inside it.